**Our data inventory has a single "retention" cell for Claude sessions. What goes in it?**

One cell won't hold it, because the Compliance API for Claude Enterprise organizations treats its two session families differently.

Local sessions run on users' machines, as Cowork in Claude Desktop does. Their transcripts are retained for 6 years by default. When your organization has set a finite custom conversation retention period, that period applies, and organizations with HIPAA readiness enabled get 30 days.

Remote session transcripts, such as Cowork in the cloud and Claude Tag, have no default retention period at all. Don't record that as "forever", though. Other events still delete them, such as deletion of the chat or scheduled task that started a session. Give each family its own row.